**Why can't a teammate see whether a profile is linked?**

A developer testing Linked billing (beta) opens the User profiles page in the Claude Console and finds no link status for the customer's profile. The role may be the reason, since only Admin members are shown **Linked** there. Verifying a connection involves two places: that status on the profile, and the OAuth app's **Overview** tab, which should name the customer under **Linked customers** with the same connection ID your back end saved.